"We'll scan every picture for hidden instructions before the model sees it," says the lead developer of a secondhand furniture marketplace. Her listing assistant on `claude-opus-5-6` would pull product photos from a free third-party server that nobody on the team has vetted.

That filter has nowhere to run if the photos arrive through the MCP connector, the Messages API beta that calls tools on remote Model Context Protocol (MCP) servers. With the `mcp-client-2026-11-21` header, an image from an MCP server goes to Claude first; the application's code sees it only afterward, in the response. A photo can contain text written to steer Claude, an attack known as indirect prompt injection. The safeguard therefore sits earlier, in the choice of server: list in `mcp_servers` only servers the team trusts, and leave the unvetted photo service out.